**Q: What has to be in place before we can turn on Claude Security?**

Anthropic's AI-native SDLC playbook, dated August 21, 2026, says that Claude Security, the hosted service for scheduled codebase scanning, is available to Claude Enterprise organizations in public beta. It lists these infrastructure requirements:

- The Anthropic GitHub App is installed on the target repositories, which are on cloud-hosted github.com.
- Claude Code on the Web is enabled.
- Extra Usage is turned on with a spend limit set.
- The people who run scans have premium seats.
- An admin has switched the feature on at claude.ai/admin-settings/claude-code.

The playbook also names process prerequisites: a PR review gate, hooks acting as approval gates, and the `intent.md` planning format for findings too large for a single PR.